At a water utility, the cluster that links Claude to meter-reading tools has allowed only Anthropic's hostnames since go-live. A developer now plans a version bump and wants to know what else to request from the network team.

Installing or upgrading the MCP tunnel stack in Claude Enterprise needs two more kinds of outbound traffic, both on 443 TCP. First comes verification: before the install or upgrade, cosign contacts `us-docker.pkg.dev` and `tuf-repo-cdn.sigstore.dev`. Then comes the change itself, when Helm, cluster nodes and Docker connect to `us-docker.pkg.dev` or to the utility's own registry mirror.

The mirror alternative is listed for the Helm, node and Docker traffic, while cosign's destinations are those two public hostnames. A configured forward proxy does not carry either kind, because only the stack's connections to Anthropic use it.